Operational telemetry is the data that the Claude Desktop application sends to Anthropic about its own operation. It covers two categories: crash reports and product analytics. The app sends it by default, and that default also holds when Claude Desktop runs in third-party (3P) mode, where model inference is routed through a provider that the organization configures. Operational telemetry contains no prompt content and no response content. An organization can turn it off fully.